**The subagent `skills` field and its preload cap**

The `skills` field of a Claude Code subagent lists the skills to preload for that subagent. Claude Code 2.1.295 (October 8, 2026) changed it so that at most 32 skills are preloaded, and each one is preloaded only once. Skills beyond the cap are not out of reach: a subagent that has the Skill tool can still invoke the rest.